The `safeguard_results` field must reach a Claude Desktop session on an LLM gateway in a readable form for Auto mode to work. When it arrives in a form the session can't read, actions that need a review don't run and show as `Blocked`. The turn can stop with a card titled `Auto mode’s safety check was unavailable`, and a task also shows a notice that begins `Auto mode is unavailable`. Turning off **Server-side Auto mode checks**, by setting `inferenceGatewayAutoModeServerChecks` to `false`, is a temporary measure that applies only until Claude Code's built-in safety check ends.